# Incident review: applies broke after a move to a restricted runner pool

**System:** a repository managing a Slack workspace through `anthropic_beta_claude_tag_slack_workspace` in Anthropic's Terraform provider. The underlying Claude Tag API is a beta for Claude Enterprise organizations.

**What happened.** An organization owner moved the workspace onto a restricted runner pool. The resource block did not set `environment_id`, a setting that Terraform clears when it is omitted. From then on, each apply failed with `runner_pool_restricted`, the error for an apply that would change or clear the pool's ID.

**Impact.** An edit to `instructions` was part of the first failed apply. It never took effect, because this failure stores none of the resource's changes.

**A fix that failed.** An engineer tried to reset the workspace with `settings = {}`. An empty `settings` would also clear the pool's ID, so it hit the same error. Without the pool, that apply would have wiped the settings and could have turned Claude on or off across the workspace. Destroying and recreating the resource was also ruled out: a destroy only ends Terraform's management and the workspace retains its settings, and a first apply is subject to the same pool check.

**The fix that worked.** The team read `settings.environment_id` from the workspace data source, which returns the pool's `ccpool_` ID, and declared it beside the other settings:

```hcl
settings = {
  environment_id = "ccpool_..." # value from the data source
  # every other setting to keep
}
```

**Follow-up.** Channels that store a restricted pool obey the same rule, with the ID read from the channel data source.